**How to audit an integration before moving from Claude Fable 5.1 to Claude Fable 5.2**

**Step 1: Choose the target ID.** All Claude API customers can use `claude-fable-5-2`. The equally capable `claude-mythos-5-2` is for organizations verified through one of Anthropic's verification programs, such as the Cyber Verification Program.

**Step 2: Identify what builds your requests.** Claude Fable 5.2 and Claude Mythos 5.2 return a 400 error for a failed prefix check, which is the API's test that nothing before a thinking block has changed. If Claude Code, claude.ai, Claude Managed Agents or the Claude Agent SDK assembles your requests, this change leaves you unaffected and you can skip step 3.

**Step 3: Inspect your own request-building code.** Confirm that `system` and `tools` stay fixed for the whole conversation. Confirm that `messages` only grows, with no earlier message changed, reordered or removed. Confirm that each assistant turn goes back exactly as the API returned it, with all of its blocks in their original order. Code that breaks any of these rules needs testing before the switch.

**Step 4: Look for paths back to the old model.** Most models can't read Claude Fable 5.2's thinking blocks, so a return to Claude Fable 5.1 drops them and raises no error.

**Step 5: Search for `computer_20251124`.** Claude Fable 5.2 rejects this earlier computer use tool on every platform other than Amazon Bedrock. The `computer_toolset_20260801` toolset is the supported route.

**Step 6: Check the advisor tool (beta).** When Claude Fable 5.2 is the executor, the model that the advisor serves, the advisor has to be Claude Fable 5.2 or Claude Mythos 5.2.